The `anthropic_beta_memory_store` documentation in the Anthropic Terraform provider states that archiving a memory store, a named container for agent memories, can't be undone. After archiving, the store can't be attached to new sessions, its memories can't be created or updated, and the store itself can't be updated. Several operations remain available: reading its memories, deleting its memories, redacting their versions, and deleting the store.